A script that starts sessions on a Managed Agents server you host sends its requests to that server, and the server in turn calls the inference provider whenever the agent needs the model. Because the server holds its own inference credential for those model calls, the script can do without it. What the script must hold in self-hosted Claude Managed Agents is the credential for requests to your server, called the server API key.